The Auxi plugin for Claude carries one stated requirement: for most of its tools, the auxi add-in must be running in PowerPoint. Auxi, which appears in the Claude marketplace, combines the auxi connector with a skill that tells Claude which tool answers which request about a presentation. The requirement covers most of the tools rather than every one of them.